How Claude Managed Agents become self-learning systems, and what to consider when designing a memory architecture, are questions taken up in one Code with Claude talk. The talk credits the change to memory together with dreaming, the process described as checking and adding to memory between agent sessions. Design considerations for memory architectures are part of what it walks through. Its title is "Memory and dreaming for self-learning agents", and its page on claude.com offers a recording.